Stuck on a stubborn parsing bug, Fatima asked Claude Code to hand the problem to several helpers, hoping one would be cleverer. Her usage jumped, the result took longer, and the answers were no sharper.

Those helpers are subagents, and the outcome matches what they cost. The price is mostly tokens: each subagent sends its own requests, and they count against the same usage as the main conversation. Time can be a cost as well. A fresh subagent must first gather context that Fatima's conversation already held, so it can end up slower than doing the task in place.

By default, a subagent is the same model, or a smaller one, working on the same task. It offers parallelism or a fresh pair of eyes, not a smarter answer. For an easily overlooked bug, `/effort high` makes Claude check more edge cases instead.